**Decision Guide: Which Skill and Which Check for an Enterprise Zoom App Rollout**

The Zoom plugin for Claude, found at `partner-built/zoom-plugin` in Anthropic's knowledge-work-plugins repository, organizes its help as skills. Its guide "Enterprise App Deployment (Account-Wide Install / Approval)" assigns two of them to company-wide rollouts, and it pairs them with questions to ask and checks to make.

**When the concepts are unclear,** start with zoom-general. It is first in the guide's order and is there for understanding Marketplace deployment and approval concepts.

**When admin tasks should be automated,** add zoom-rest-api. This skill comes second and is optional, and the guide limits its role to admin tasks where automation is supported.

**When the request is still vague,** find out whether the app is internal, serving a single account, or a public Marketplace app. Then establish which of three arrangements the customer has in mind. An admin might pre-approve the app and leave installation to users, the app might be installed at the account level, or installs might be limited to specific users or groups. The guide lists these as matters to clarify upfront.

**When the app's scopes (the permissions it requests) have changed,** verify that users re-consented, in addition to verifying that the required scopes are approved. A related common fix is confirming that the audience and install flow are configured correctly.

**When users are blocked,** examine the account admin's Marketplace policies, which is the check the guide gives for that case.